Marisol runs partnerships at a mid-sized software company and already keeps her partner data in Crossbeam. She spends much of her day working in Claude and wonders whether she can look at that partner information there too, instead of switching between tabs.

The Claude marketplace on claude.com has a Crossbeam plugin for this. Its listing describes it as a way to "explore partner data and ecosystem insights in Claude." The plugin connects a Claude workspace to Crossbeam, with the stated aim of bringing Crossbeam's Ecosystem Intelligence into every AI workflow. To set it up, Marisol opens the Crossbeam page at claude.com/marketplace/plugins/crossbeam and selects "Add to Claude," which opens in a new tab.